**Missing telemetry streams with a gRPC receiver on port 4317**

Some telemetry from Claude Desktop on third-party (3P) never arrives when the export targets a collector's gRPC receiver for the OpenTelemetry protocol (OTLP), which conventionally uses port 4317. The app's own `claude-desktop` events always go over HTTP, and Claude tab sessions switch to HTTP on Windows or, elsewhere, when the Claude Code engine has an HTTP proxy. Those streams change protocol but keep the same address, so they are lost. The cause is the pairing of `otlpProtocol` set to `grpc` with an `otlpEndpoint` at the gRPC receiver; `http/protobuf` with the OTLP/HTTP receiver (conventionally port 4318) avoids it.